**My Claude Managed Agents endpoint gets both session events and vault credential events. Once I know which kind arrived, where do I find the ID of the thing that changed?**

Read the field in `data` that is named for the resource. After switching on `data.type`, a session event gives you `data.session_id`, and a `vault_credential.refresh_failed` event gives you `data.vault_credential_id`. Avoid the generic `data.id`, because it is deprecated. Payloads are thin, so use the named ID to fetch the resource's current state. In Python, with `event` returned by `client.beta.webhooks.unwrap()`:

```python
data = event.data
match data.type:
    case "session.status_idled":
        session = client.beta.sessions.retrieve(data.session_id)
        notify_user(session)
    case "vault_credential.refresh_failed":
        alert_oncall(data.vault_credential_id)
```

`notify_user` and `alert_oncall` stand for your own functions.